**Troubleshooting: a Claude Tag Bundle's new instructions seem to have no effect**

Applies to Update Bundle in the Claude Tag API, a beta (`experimental-claude-tag-2026-10-21`) for Claude Enterprise organizations only. A Bundle's instructions are text stored on the Bundle, changed through the `instructions` field (`Instructions` in C# and Go).

**Symptom: a session in progress still follows the old text.**
This is expected. A running session keeps the instructions that it started with, and an update to the Bundle doesn't replace them. Test the change in a session that starts after the update.

**Symptom: the new text is missing from the Slack channel's settings.**
A Bundle's instructions are never shown in the settings of a channel or workspace. That holds even for the read that reports what applies in a channel, so their absence there says nothing about whether the update was stored.

**Symptom: you tried to clear the instructions and they're still there.**
Look at the JSON body that your client sent. Both `null` and an empty string clear the instructions, but some clients drop a `null` field from the request, and a request without the field changes nothing. Send this body:

```json
{"instructions": ""}
```

**Symptom: clearing with a space returns `400`.**
Text with no visible character clears the instructions of a channel or workspace, which accept different values. For a Bundle, the same text is refused. Use the empty string.

**Symptom: stray blank lines surround the stored text.**
Update Bundle stores text with no trimming. Remove unwanted white space before you send it.